**Perceived speed, actual speed and quality: a question-answering example**

Consider a tool that uses the Claude Messages API to answer questions about product manuals. Its developers care about three properties, and each one calls for a different kind of work.

*Perceived speed* is how responsive the tool feels. Streaming addresses it: the Messages API sends the response in increments over server-sent events rather than holding everything until the output is complete. The increments are called deltas, and they include text deltas, tool use deltas and extended thinking deltas. A reader sees the answer about a manual appear in real time.

*Actual speed* depends partly on token count, since fewer tokens to process and generate mean a faster response. Trimming has a risk, however. Claude lacks context on your use case and might not make the intended inferences when instructions are unclear.

*Quality*, for this tool, largely means avoiding hallucinations, which are false or unsupported statements presented as fact. To minimize them, the prompt can let Claude say that it is unsure, require answers to rest on direct quotes from the manual, and have claims checked against citations.

These goals can collide. A developer shortening the prompt might delete the instruction to quote the manual, gaining speed and losing grounding. The Claude Cookbook's latency optimization notebook demonstrates a safeguard: it applies a single latency reduction technique at a time and checks that output quality remains above a threshold. Applied to the manual tool, that means shortening the prompt as its own step, scoring the answers, and keeping the edit only if the score clears the threshold the team has chosen.